**Continue, resume and fork as `query()` options (Claude Agent SDK)**

Continue, resume, and fork are option fields that you set on `query()` in the Claude Agent SDK. They control how a call returns to a prior session, the stored conversation history of an earlier run. In Python the fields belong to `ClaudeAgentOptions`, and in TypeScript they belong to `Options`. Here is continue, set through the Python options class:

```python
from claude_agent_sdk import ClaudeAgentOptions

options = ClaudeAgentOptions(continue_conversation=True)
```